A craft brewery tracks fermentation batches with a Go backend, and Claude runs code to compute each batch's gravity curve. The developer's first approach dumps the whole reply to a string and searches it for numbers, which breaks whenever the reply changes shape.

The Anthropic Go SDK returns code execution activity as typed blocks in `response.Content`. Loop over them and type-switch on `block.AsAny().(type)` with three cases. `anthropic.ServerToolUseBlock` is the call to the server-run tool. `anthropic.BashCodeExecutionToolResultBlock` is what the non-beta `CodeExecutionTool20260521Param` returns on `client.Messages.New`. `anthropic.CodeExecutionToolResultBlock` can arrive instead when another tool lists code execution in its `AllowedCallers`, as `web_search_20260209` and later do by default.

```go
for _, block := range response.Content {
    switch b := block.AsAny().(type) {
    case anthropic.ServerToolUseBlock:
        fmt.Println("tool:", b.Name)
    case anthropic.BashCodeExecutionToolResultBlock:
        fmt.Println("bash result type:", b.Content.Type)
    case anthropic.CodeExecutionToolResultBlock:
        fmt.Println("result type:", b.Content.Type)
    }
}
```

Both result blocks carry a union in `b.Content`, so check `b.Content.Type` before reading other fields.